**Q: We plan our model upgrades a year ahead. When did Claude Mythos 5.2 come out, and how long can we count on it staying around?**

Anthropic released Claude Mythos 5.2 (model ID `claude-mythos-5-2` on the Claude API) on November 9, 2026. Its retirement will come no sooner than November 9, 2027, one year after release. Read that date as the earliest point at which the model could be retired; it is not an announced shutdown day. The lifecycle status is "Active (verification required)". The qualifier is there because only organizations verified through Anthropic's verification programs, such as the Cyber Verification Program, can use the model.